**Q: I run multi-agent workflows in Claude Code. Are there hook events for a teammate going idle or a task finishing?**

Yes, there is one for each. Claude Code 2.1.33, released February 6, 2026, added two hook events for multi-agent workflows: `TeammateIdle` and `TaskCompleted`. A hook event is a named moment that your hook can be attached to, and these names must be spelled with that exact capitalization. They arrived one day after version 2.1.32 (February 5, 2026) introduced agent teams for multi-agent collaboration. That feature was released as a research preview, was described as token-intensive, and required setting `CLAUDE_CODE_EXPERIMENTAL_AGENT_TEAMS=1`. You need 2.1.33 or later for the two events.